A product designer is sketching dropdown menus for a ticket tracker and needs the fixed lists of choices: kinds of ticket, urgency levels, sprint stages and user permissions. Canopy, the JIRA-like app specified in the build plan of Anthropic's archived `riv2025-long-horizon-coding-agent-demo` repository, fixes these lists as five Zod enums in `shared/src/schemas/common.ts`. A Zod enum accepts only the strings it lists.

```typescript
export const IssueType = z.enum(['Epic', 'Story', 'Bug', 'Task', 'Sub-task']);
export const Priority = z.enum(['Highest', 'High', 'Medium', 'Low', 'Lowest']);
export const SprintStatus = z.enum(['future', 'active', 'completed']);
export const StatusCategory = z.enum(['todo', 'in_progress', 'done']);
export const UserRole = z.enum(['admin', 'member', 'viewer']);
```

Capitalization differs between them: issue types and priorities are capitalized, while sprint statuses, status categories and roles are lowercase. Other schema files import these enums; `issue.ts`, for example, takes `IssueType` and `Priority` from `./common`.